A new hire who has built several Python web services opens his team's gateway in a browser, expecting the interactive page that lists every endpoint. It isn't there, and he wonders whether the deployment is broken.

The missing page is intentional. His team started from the Claude Tag Custom Gateway sample in the GitHub repository anthropics/claude-tag-wif-gateway-sample, and that sample turns off FastAPI's interactive documentation and OpenAPI routes: `/docs`, `/redoc` and `/openapi.json`. With them off, the gateway does not publish its route list.

An agent can still learn what the gateway offers. The discovery route `GET /list-services` returns the services that the calling agent's principal, its mapped identity in the team's system, may use. To learn the routes themselves, he can read `gateway/main.py`, which holds the readiness, discovery and proxy routes.